Between one failed attempt and the next, the Anthropic Go SDK has two possible sources for the pause. Its fallback is a short exponential backoff, meaning the wait grows with successive attempts. The Claude API can specify the wait itself, however, and the SDK then holds off for the length of time stated in the response's `retry-after` header rather than using the backoff.